**One app, four platforms, one set of rules**

Priya leads engineering at a tutoring startup. Her students join live lessons from Android phones, iPhones, Macs, and a 3D classroom built in Unity. Four small teams built those clients, and she wants a student to get the same lesson no matter which device is in their hands.

The Zoom plugin, a partner-built Claude plugin in Anthropic's knowledge-work-plugins GitHub repository, has a use-case guide for this problem, titled "Native Video SDK Multi-Platform Delivery". Its stated goal is to ship one product experience across Android, iOS, macOS, and Unity while keeping three things aligned: token auth, session behavior, and upgrade policies. To reach that goal, the guide lays out which plugin skills to chain, a recommended delivery model, failure modes to plan for, and a checklist of outputs to produce.